A sales director has watched quote requests fade away whenever a customer stops replying, with nobody ever choosing to drop them.

The `customer-inquiry-intake` skill in Anthropic's Claude for Manufacturing plugin addresses this silence. When no answer arrives within the configured interval, the inquiry surfaces as stale, carrying its provisional bid/no-bid recommendation and its still-open questions.

"Stale is a visibility change, never a status change." The skill does not cancel, decline, close or no-bid an inquiry because a customer went quiet. The inquiry stays open and the decision stays with the estimator, who can quote it with exclusions or drop it deliberately. Both count as decisions, while aging out silently does not. The skill's reference calls silent aging-out the single most common way a request for quote (RFQ) joins the unbid book, the requests that never received a bid.